Botify MCP is a Claude marketplace plugin that, by its listing's account, lets users check which pages AI bots reach. Three kinds of data support the check: the user's crawler data, log files and Google Search Console data. This capability is part of the plugin's broader role of bringing GEO and SEO data from Botify into Claude.